**Which Claude models support refusal handling with a resumption token?**

Handing a refused turn to another model with a resumption token is a beta capability that covers five Claude model families. The Fable models are `claude-fable-5`, `claude-fable-5-1` and `claude-fable-5-2`, and the Mythos models are `claude-mythos-5`, `claude-mythos-5-1` and `claude-mythos-5-2`. Opus support spans `claude-opus-4-8`, `claude-opus-5`, `claude-opus-5-5` and `claude-opus-5-6`. For Sonnet the list is `claude-sonnet-5`, `claude-sonnet-5-5` and `claude-sonnet-5-6`, and Haiku has one entry, `claude-haiku-5-5`. The capability belongs to Resumable Messages, whose beta header is `resumption-2026-10-08`.